Priya, a marketing coordinator, opens a Slack thread about a newsletter draft and sees a small card from Claude that none of her teammates have mentioned. She wonders whether the whole channel is looking at it too.

What she found is a private suggestion from Claude Tag, Claude working in Slack. A private suggestion is a card Claude posts in a thread, visible to exactly one person in the channel. Priya can recognize it by its label, "From Claude, only you can see this". The card describes the task Claude is offering to do for her, and it carries two buttons, **Yes, do it** and **No thanks**. Her teammates haven't reacted because the card doesn't appear for them; the decision to accept or decline is hers.